Choosing where Safety Cases are delivered in Enterprise Frontier Safeguards, a beta feature, doesn't change the fact that Anthropic maintains a record of its own. Authorized Anthropic personnel are able to read that record, and no prompts or responses appear in it. What the record covers is Safety Cases, Safety Notices, and your Safety Case Responses, known together as Safety Correspondence.